**Getting a refresh token for a managed MCP server**

To obtain a refresh token during sign-in to a managed MCP server, Claude Desktop can extend the scopes that it requests. It does so only if the authorization request already has a scope and the authorization server advertises the extra one in its metadata. The extra scope is `offline_access`. Two keys in the entry's OAuth configuration let an administrator change which scopes are requested: `oauth.appendOfflineAccess` and `oauth.scope`.